**Q: Right now I regex the result text to spot overload failures. Anything cleaner?**

Yes, check a field instead. Version 0.3.223 of the Claude Agent SDK for TypeScript added `api_error_status: 529` to result messages for repeated 529 overload failures, so SDK consumers can detect overload terminations structurally instead of matching message text.

Given a result message in `result`:

```ts
if (result.api_error_status === 529) {
  // ended after repeated overload failures
}
```

The field appears on the result message, and the 0.3.223 change concerned repeated 529 failures. With that version or later installed, you can retire the regular expression.